For one of Zoom's two SDKs, the number of attendees does not enter the billing calculation; only the length of the meeting does. That SDK is Meeting SDK, and its unit is host minutes, as listed in the billing table of the Zoom plugin's "Minutes Calculation for Billing" guide in anthropics/knowledge-work-plugins. Video SDK works differently there, adding up each participant's duration into participant-minutes.